**Chat capability default in custom roles**

Chat is the Claude Enterprise custom role capability that gives access to chat on the web, desktop, and mobile apps. It is enabled by default for all custom roles, including roles that were created before this capability was added. To restrict chat for a specific role, toggle Chat off when editing that role. A member still has chat if another of their custom roles grants it.